The `/comps` command in Anthropic's anthropics/financial-services repository tells Claude, in its third step, to generate an Excel file with five parts. A header block carries the analysis title, the companies, the date and the units. An Operating Statistics & Financial Metrics section and a Valuation Multiples section hold the company data. Each metric gets a statistical summary, and a notes section documents the sources and methodology behind the comparable company analysis.